Some applications are sensitive enough that their builders want everything to sit inside the AWS security boundary. For calls to Claude, this is possible when AWS manages the inference infrastructure and nobody at Anthropic has access to it. That arrangement is known as zero operator access, and it is how Claude in Amazon Bedrock (the Messages API on the `bedrock-mantle` endpoint) is run.